**Briefing: access, confirmation, signatures and storage in the PaperOffice plugin for Claude**

The PaperOffice plugin in the Claude marketplace gives Claude actions that go beyond reading documents. It can start workflows, send documents to human review, request e-signatures and place legal holds. PaperOffice sets out the controls on these actions under the heading "Safe by design". The points below are the company's own statements.

**Identity.** Claude signs in to PaperOffice with OAuth, an authorization protocol, and acts only as the user. The user's existing permissions and workspace rules apply to whatever Claude does in the account.

**Tool labels.** Every tool carries one of three labels:
- read-only
- writing
- deleting and sending

PaperOffice gives the purpose of this labelling as allowing changes to require the user's confirmation.

**Signatures.** Requesting an e-signature and signing are separate steps done by separate parties. In PaperOffice's words, "Signatures stay with people". Claude's part is sending the signing request. The signer then signs on the signing page with an SMS code.

**Storage.** A customer's documents are held in one of two places: PaperOffice's own data center in the EU, or the customer's own server or NAS (network-attached storage). PaperOffice refers to the second arrangement as BYOS.

**Certifications.** PaperOffice says it holds both ISO 27001 and SOC 2 Type II.